**`/etc/claude-desktop/managed-settings.json`**

`/etc/claude-desktop/managed-settings.json` is the Claude Desktop policy file on Linux, where the app is in beta. It is owned by root and holds the policy keys as a JSON object. Claude Desktop refuses the file if anyone other than root can write to it, and the same applies if anyone other than root can write to its folder. This file is separate from Claude Code's managed settings file.